Before a release, Ingrid reviews the automation that her mobile team built around Claude. The author listed the agent's tools as approved in advance and noted in the pull request, "with these on the list, nothing can ever be held up". Ingrid doubts that the list reaches that far.

Her doubt is justified for the Python Agent SDK. An allow rule approves matching tool calls ahead of time, so they run without calling `can_use_tool`, the callback that replaces the interactive permission prompt. There is an exception: a set of actions exists that no permission mode auto-approves, and an allow rule doesn't pre-approve those actions either. The author should correct the note and stop assuming that an allow rule covers every action. How permissions are evaluated determines which of those actions reach the callback and what happens to them in `dontAsk` and `auto` mode.